**Two cost codes, no region label**

Amara, a budget controller, suspects that some claude.ai Projects under cost codes CC4410 and CC4420 were never given a `region` tag, and she wants their token usage in one report. The `tags` filter on the Claude API's beta endpoint `GET /v1/organizations/analytics/usage` can express that. Values for one key combine with OR, different keys combine with AND, and an empty value matches usage with no value for that key:

```
GET /v1/organizations/analytics/usage?starting_at=2026-03-01T00:00:00Z&tags[claude_project][cost_code][]=CC4410&tags[claude_project][cost_code][]=CC4420&tags[claude_project][region][]=
```

A request may hold at most 20 values across all keys, and they can appear in request logs because they are in the URL. A parent organization's API key gets a 400, as does an organization that can't use these tags or has HIPAA readiness enabled. Amara needs the `read:analytics` scope or an Admin API key.